**Act 5, "Talk to the head of research": order of events**

Act 5 of the research-desk workshop in Anthropic's cwc-workshops repository has participants put a portfolio question to the head-of-research agent. The head first reads the desk memory, then calls the custom tool, and its session goes idle at `requires_action`. The server fans out one analyst session per ticker, the validated scorecards return as the tool result, and the head writes the ranked report in the same conversation. A memory-only follow-up causes no dispatch. Closing and reopening the tab keeps the conversation, since none of it ever lived in the browser.